# Before and after: a tutoring service at production volume

A tutoring service answers thousands of student questions a day against one course reader, which it sends as the system prompt through the Claude API Python SDK.

**Before**

```python
response = client.messages.create(
    model="claude-opus-5-6",
    max_tokens=16000,
    system=course_reader,
    messages=[{"role": "user", "content": question}],
)
```

**After**

```python
response = client.messages.create(
    model="claude-sonnet-5-6",
    max_tokens=16000,
    cache_control={"type": "ephemeral"},
    system=course_reader,
    messages=[{"role": "user", "content": question}],
)
```

**First change: the model.** The prototype used the default, `claude-opus-5-6`, at $4.00 input and $20.00 output per 1M tokens. Bulk production traffic is the case for which `claude-sonnet-5-6` is suggested, and its $2.00 and $10.00 rates are half of those.

**Second change: automatic prompt caching.** Caching makes repeated context cheaper on subsequent requests. The automatic variant is the least work to adopt: `cache_control={"type": "ephemeral"}` appears once, as a top-level argument of `create`, and the API caches the last cacheable block. A large document in `system` is a typical use.

**What to expect on the bill.** The first request that carries the reader is not discounted. Savings start when the context recurs, and they cover only what was cached. The size of the saving should be worked out from the `claude-sonnet-5-6` cache-read price, because that price is set per model and a figure calculated for `claude-opus-5-6` does not carry over.

**What was left alone.** The service also has an endpoint that grades one uploaded essay per request. Each essay is seen a single time, so caching it would save nothing.